An internal operations assistant connects to calendars, ticketing, billing and deployment systems, and its tool list has grown long. The developer notices that even a one-line question produces a large input, and he has begun writing keyword rules to decide which integrations to attach.

The overhead comes from the tool definitions. In the Claude API, everything in a request occupies the context window, the working memory Claude draws on for a response, and tool definitions are included alongside the system prompt and messages. A long catalog leaves less space for the conversation.

Claude Platform's tool search tool addresses this by letting the developer defer tool definitions, which lowers the context that those definitions consume. He can measure the effect by estimating requests with the token counting API before sending them, or by comparing the `usage` field in responses before and after deferring.